Trace storage is filling up at the small game studio where Lena administers the build servers. A nightly C# job writes item descriptions with Claude, and nobody reads the traces that the Anthropic client contributes. She wants them off for this one job, preferably without editing its code.

The job uses the Anthropic.Aws package of the Anthropic C# SDK, whose version 0.6.0 (2026-10-14) added native OpenTelemetry tracing, meaning that the client emits its own trace spans. That release provided two ways to disable it. Lena can set a variable in the job's environment:

```
ANTHROPIC_OPEN_TELEMETRY=false
```

A developer who prefers to make the choice in code can initialize the client with this setting:

```csharp
OpenTelemetry = false
```

Either one disables the tracing. Since Lena controls the server configuration and not the repository, she uses `ANTHROPIC_OPEN_TELEMETRY=false`.